**Entering PKCE settings for a bootstrap server on an admin workstation**

Connecting Claude Desktop to a bootstrap server, the organization's HTTPS configuration endpoint, through PKCE takes five values. One is the endpoint address, for example `https://YOUR_BOOTSTRAP_HOST/user/bootstrap`. The other four are Bootstrap OIDC parameters: Client ID, Issuer URL, Scopes and Redirect port. With Microsoft Entra ID the issuer is `https://login.microsoftonline.com/YOUR_TENANT_ID/v2.0`, the scopes are `openid offline_access YOUR_CLIENT_ID/.default`, and the port stays empty, whereas Okta needs the port set. On an admin workstation, all five go into the configuration window's **Source** section, on the **Bootstrap config URL** card.